**We maintain Python and TypeScript versions of one desktop driver. What's the import location for the per-tool input types in each language?**

Each SDK keeps all of them in one module. For the beta computer toolset, Python imports from `anthropic.types.beta` and TypeScript imports from `@anthropic-ai/sdk/resources/beta`:

```python
from anthropic.types.beta import BetaComputerKeyInput, BetaComputerScreenshotInput
```

```typescript
import type {
  BetaComputerKeyInput,
  BetaComputerScreenshotInput
} from "@anthropic-ai/sdk/resources/beta";
```

The rule has no gaps. Four computer use tools take no input fields at all (`screenshot`, `cursor_position`, `left_mouse_down` and `left_mouse_up`), yet they still have input types, and those come from the same modules. `BetaComputerScreenshotInput` above is one of them, and `BetaComputerCursorPositionInput` is another.